# Migration checklist: splitting a Go worker into a poller and per-session containers

A Go service for a self-hosted Claude Managed Agents environment often starts as one always-on `EnvironmentWorker`, whose run loop both polls Anthropic's work queue and executes tools in the same process. These steps convert it so that every session gets a new container.

1. **Reduce the service to an orchestrator.** It keeps the polling and gives up tool execution. Use the mid-level work poller:

```go
poller := environments.NewWorkPoller(ctx, client, environments.WorkPollerOptions{
    EnvironmentID:  environmentID,
    EnvironmentKey: environmentKey,
    AutoStop:       param.NewOpt(false),
})
for poller.Next() {
    item := poller.Current()
    dispatch(item) // your code: filter, then start a container
}
if err := poller.Err(); err != nil {
    return err
}
```

   The struct also accepts `BlockMs`, `ReclaimOlderThanMs` and `Drain`.

2. **Add a type filter in `dispatch`.** `HandleItem` ignores work items that are not sessions, but your launch code runs before any such call. Skip items where `work.data.type != "session"`.

3. **Pick the container's entrypoint.** It runs `ant beta:worker run` or the SDK's single-item handler, `EnvironmentWorker(...).handle_item()`, named `HandleItem()` in Go. Sessions that attach memory stores leave no choice and need the SDK handler.

4. **Leave the environment key behind.** The old process held `ANTHROPIC_ENVIRONMENT_KEY`, and the orchestrator still needs it to poll. The containers must not receive it, because it unlocks every session in the environment. They run on the per-session work secret, injected as `ANTHROPIC_WORK_SECRET` and never logged.

5. **Check versions in the image.** Running on the secret alone takes Go SDK 1.72.0 or `ant` CLI 1.32.0 at minimum. The floor is 1.5.0 for the Python SDK and 0.125.0 for the TypeScript SDK.